# Two ways to stop sharing a Claude chat, and when to use each

A shared Claude chat is a snapshot of the conversation that people view through a direct link. You can withdraw that link from inside the chat or from a list in your settings.

**Use the chat's own menu when you know which conversation it is.** Open the chat, go to the "Share" menu, and click the visibility dropdown. Changing it from "Public" to "Private" disables the direct link.

**Use the Shared chats log when you need to find out what you've shared.** This log is available on Free, Pro, Max, and Ultra plans. Go to Settings > Privacy, look for the Privacy settings section, and click "Manage" beside Shared chats. A modal named Shared chats opens with a title, a date shared, and a link for each chat. Every entry has an "Unshare" option next to it, and clicking it revokes access to the last snapshot you shared of that chat.

| Situation | Where to go |
|---|---|
| The chat is already open | "Share" menu, then visibility dropdown, then "Private" |
| You remember sharing something but not which chat | Shared chats modal, scanning titles and dates |
| Several links should be withdrawn | Shared chats modal, "Unshare" next to each one |
| You want to confirm whether anything is shared | Shared chats modal |

In the last case, an account with no shared chat snapshots shows the message "No shared content found" in the modal.